A backcountry trip planner keeps a `model` column in its conversations table, filled from the app's default setting. After a declined question is rescued by the backup, that column still names the first model, and the hiker's next message goes back to it.

The value to save is in the Claude API response itself. After a refusal retry loop, the `model` field of the final response names the model that answered. With the Python SDK, where `response` is the last result of `client.messages.create`:

```python
print(response.model, response.stop_reason)
```

If `claude-haiku-5-5` declined with `stop_reason: "refusal"` and `claude-sonnet-5-5` then replied, the output is:

```text
claude-sonnet-5-5 end_turn
```

The planner should write `response.model` into that column and pass it as `model` on later turns, so the rest of the hiker's conversation stays on `claude-sonnet-5-5`.